**I fixed a bug in a plugin I'd already shared in Claude. Do I need to reshare it?**

There's no need. On Team and Enterprise plans, the people who have your shared plugin turned on get the new version wherever they use Claude, and that includes chat on the web. One thing to watch: a new version can turn the plugin off for them, for example when your edit adds a hook. If that happens, they can turn it back on themselves.